**Q: Do the summary and vector engines in the Cookbook's Claude router example take the same options?**

They differ. In the Claude Cookbook RouterQueryEngine notebook (March 1, 2024), each LlamaIndex index becomes a query engine through `as_query_engine()`, but only the summary one receives arguments. With `documents` holding the loaded essay, the Python is:

```python
from llama_index.core import SummaryIndex, VectorStoreIndex

summary_index = SummaryIndex.from_documents(documents)
vector_index = VectorStoreIndex.from_documents(documents)

summary_query_engine = summary_index.as_query_engine(
    response_mode="tree_summarize",
    use_async=True,
)
vector_query_engine = vector_index.as_query_engine()
```

The summary engine sets `response_mode` to `"tree_summarize"` and turns on `use_async`. The vector engine is created with an empty argument list.